**Planning an admin screen and a budget**

A helpdesk product for a bike-rental chain is moving to server-held conversations. The product manager asks for a page listing active ones with a delete button, a cost forecast, and confirmation of where the feature runs.

The feature is message threads, a Messages API beta that uses the `thread` parameter and the header `message-threads-2026-08-12`. No API exists to list threads, read one, or delete one, so a conversation browser has to draw on the app's own records.

The forecast needs no adjustment for threads, because they change neither pricing nor rate limits. Their benefit is smaller requests and a lower, steadier time to first token as conversations grow.

Threads run on four platforms: the Claude API, Claude Platform on AWS, Claude Models on Google Cloud (Anthropic managed), and Claude in Microsoft Foundry.